**Glossary of the Claude Academy enrollment object**

The terms below describe what the Admin API returns when it lists Claude Academy enrollments. The endpoint serves Claude Enterprise organizations only, excludes those with HIPAA readiness enabled, and takes an Enterprise Admin API key with the `read:academy` scope.

**Claude Academy.** Anthropic's site of courses on using Claude, at academy.claude.com.

**Enrollment.** The record of one member in one course. Its `type` field reads `academy_enrollment`.

**`data`.** The array in the list response that holds the enrollments. When it is empty, no enrollments count toward your organization.

**`next_page`.** The field that sits beside `data` at the top of the response. In a sample response that fits on a single page, its value is `null`.

**`actor`.** The object that says whose enrollment it is. When `actor.type` is `user_actor`, it contains `user_id` (for example `user_01J3K4L5M6N7P8`) and `email_address` (for example `sam@example.com`). Anthropic can add further actor types, so test the type first. In Python, write `if enrollment.actor.type == "user_actor":` ahead of any access to the other actor fields.

**`course_id` and `course_title`.** The two fields that name the course, such as `acco_tk9do23ky8ac` and "Claude Code 101".

**`status`.** An object with its own `type`. A finished course has this form:

```json
{"type": "completed", "completed_at": "2026-10-08T18:04:00Z"}
```

**`created_at`, `updated_at` and `badge_issued_at`.** The timestamps at the top level of an enrollment. Note that `completed_at` isn't among them, because it is nested inside `status`.